The OAuth apps page of the Claude Console (platform.claude.com/customers/oauth-apps) is where an Admin registers a product for Linked billing, the beta feature that lets customers pay for Claude usage through their own organizations. The sequence is:

1. Click **Create**.
2. Enter the app's name and redirect URI.
3. Under **What the app can do**, confirm that **Bill and link to organizations** is selected, which grants the `billing:attribution` scope.
4. Select **I accept Linked Billing Terms on behalf of** your organization.
5. Click **Continue**.